Tens of thousands of data points, spread over dozens of systems and hundreds of components, lie behind every ton of carbon that one removal company takes out of the atmosphere, according to an Anthropic case study. The records include truck scale tickets and meter readings from pyrolyzers, the machines that convert biomass to bio-oil, and all of them have to be tracked and verified before carbon credits are certified. The company is Charm Industrial, and that account of the records comes from its Head of Product, Kevin Niparko.